**Filtering on `block.type == "tool_use"` in Python**

The `type` attribute of a content block identifies which blocks in a Claude API response are tool requests: those have the type `"tool_use"`. A list comprehension over `message.content` collects them. Your own `run_tools` function can then loop over the collected requests, run each tool, and build a list of tool result blocks to send back to Claude.

```python
def run_tools(message):
    tool_requests = [
        block for block in message.content if block.type == "tool_use"
    ]
    tool_result_blocks = []

    for tool_request in tool_requests:
        ...  # process each tool request
```